**Q: I'm fairly new to Python packaging. I'd like to make my own local build of the Claude Agent SDK for Python, with the Claude Code command-line tool packed inside. Where do I begin?**

From a checkout of the anthropics/claude-agent-sdk-python repository, install two build dependencies and then run the project's build script:

```bash
pip install build twine
python scripts/build_wheel.py
```

The first command installs `build` and `twine`. The second produces a wheel, which is Python's installable package format, with the Claude Code CLI bundled in it. The script accepts several options, and you can list all of them with:

```bash
python scripts/build_wheel.py --help
```